Between reading Security posture activities from the Anthropic Compliance API and writing them to storage, a pipeline that you operate can reshape each activity into an openly defined format for security events. The schema used for that step is OCSF, the Open Cybersecurity Schema Framework. You perform the conversion yourself, in this order: read the activity, map it to its OCSF class and attributes, then store it.